Marcus wants a realistic sample for a workflow he is adding to Claude for Financial Advisors. He has a real brokerage statement on his desk and figures that blacking out the name and account number will make it fine to commit.

The plugin's design rules rule this out. Anthropic's contributing guide forbids client data in the repository, and it closes the exact gap Marcus had in mind: "Never paste real statements, holdings, names, or account numbers, even redacted." Demo material must be clearly fictional, so he needs to invent the household and its figures from scratch.

This matches how the plugin works in use. It holds no client data itself; when an advisor runs a skill, Claude pulls what it needs from the connected third-party systems.